**Keeping the Claude API request shape on Google Cloud**

Suppose your HTTP code already sets an `anthropic-version` header, puts `model` in the body, and targets `/v1/{endpoint}` paths. That is the Claude API format, and one of the two Google Cloud offerings of Claude uses it: Claude Models on Google Cloud (Anthropic managed). Its endpoints are Claude API endpoints, and its request format is the same as the Claude API's.